Veterinary clinics are the customers of a practice-management vendor that is adding Claude to its software. The vendor's rollout plan has stalled on a basic question: which clinics can be signed up under which arrangement, and how much setup does that take?

On Claude Platform, the answer starts with a classification. A developer who serves its own customers, called end customers, with Enterprise Frontier Safeguards (EFS), or with zero data retention (ZDR) on certain models, first labels each offering as promptable or non-promptable. Promptable means the clinics can give Claude open-ended instructions and get open-ended output. Non-promptable means the product reliably limits the instructions, the output, or both.

The label settles two things in the vendor's plan: which end customers the offering can serve, and how many user profiles it needs. So the vendor classifies each Claude feature before assigning clinics to EFS or ZDR.